**I'm adding ML-DSA support to our transparency log verifier. My library wants a context parameter, and the key string doesn't start with `0x02` like the ECDSA one. What am I missing?**

Pass an empty context string. When a key in the Access Transparency log (beta) has `algorithm` set to `ml_dsa_65`, its checkpoint signature is ML-DSA-65, as defined in FIPS 204, over the note body: the bytes before the blank line, with the trailing newline.

The prefix differs because each algorithm has its own type identifier. The base64 part of an `ml_dsa_65` key's `verifier_key` decodes to three pieces in order: the byte `0xff`, the text `axt.anthropic.com/ml-dsa-65`, and the DER-encoded public key. Checkpoints that the log serves from February 5, 2027, carry this signature alongside the ECDSA one.